Improving a draft proof, in the math-proof Claude Code plugin, means three kinds of work: deriving the shakiest steps again, searching for mistakes the way a hostile referee searches, and verifying each concrete computational claim with `python3`. The result must be a `proof.md` strictly better than the one received. `/math-proof:siege` assigns this work to its judge through the REFINE BRIEF, in successive steps `refine_2`, `refine_3` and so on.